**How do I get a specific file or a screenshot in front of Claude Code without describing it? Bonus question: can I try an MCP server just once?**

All three needs were covered by Claude Code 0.2.75, released on April 21, 2025. For a file, @-mention it in your prompt, which adds it directly to context. For a screenshot, drag the image file into the prompt or copy and paste it there.

For the bonus question, that version added a way to run one-off MCP (Model Context Protocol) servers by passing a config file when you launch:

```bash
claude --mcp-config <path-to-file>
```

Replace the placeholder with the path to your own file. Version 0.2.75 also improved the performance of filename auto-complete.